An IT director at a twelve-person startup is handed a set of survey numbers by a board member and wonders whether anyone in a role or company like his was asked. The numbers are from Anthropic's The 2026 State of AI Agents Report, and its methodology describes who responded. The late-2025 survey, run with the research firm Material, drew on engineering leaders, IT executives and technical decision-makers. Their organizations ranged from startups to large enterprises and spanned multiple sectors. So the pool of over 500 US technical leaders did include IT executives, and it did include startups. He can tell the board member that the results reflect the views of people in technical leadership roles, gathered from small and large organizations together.